A high school music teacher wants to support groups that work on river cleanup. She also has a flyer from one organization that prints only a short name and an EIN, the identifying number by which a nonprofit can be looked up. She would like to learn more before giving.

As a member of Daffy, a donor-advised fund, she can use the Daffy MCP plugin in Claude for both questions. Its Claude marketplace listing says that users can search 1.5M+ US nonprofits by name or by cause, or look one up by EIN. The result gives the charity's mission, location, website and Daffy profile. The teacher can ask Claude to search by cause for river cleanup, then enter the EIN from the flyer to see that organization's mission and where it is located.